**The 16 tools of the SignNow MCP server, compared by group**

The SignNow MCP server connects Claude to a user's SignNow eSignature account and provides 16 named tools. Sorting them by name produces three groups of six, six and four.

| Group | Count | Tools |
|---|---|---|
| Listing, creating, sending and updating | 6 | `list_all_templates`, `list_documents`, `send_invite`, `create_from_template`, `send_invite_from_template`, `update_document_fields` |
| Embedded workflows | 6 | `create_embedded_invite`, `create_embedded_sending`, `create_embedded_editor`, `create_embedded_invite_from_template`, `create_embedded_sending_from_template`, `create_embedded_editor_from_template` |
| Retrieval | 4 | `get_invite_status`, `get_document_download_link`, `get_signing_link`, `get_document` |

The embedded group is the most regular of the three. Every name in it begins with `create_embedded_`, continues with invite, sending or editor, and comes in two versions, one with the suffix `_from_template` and one without it.

All four retrieval tools begin with `get_`. Their names point to different objects: the status of an invite, a download link for a document, a signing link, and the document itself. Two of them end in `_link`, namely `get_document_download_link` and `get_signing_link`.

The first group is more mixed. Two of its tools start with `list_`, one for templates and one for documents. The pair `send_invite` and `send_invite_from_template` repeats the plain-and-template pattern of the embedded tools, while `create_from_template` and `update_document_fields` have no such partner. Across the whole SignNow set, five tool names end in `_from_template`.